A Go developer who writes a raw JSON schema as a map for Claude's structured outputs, which make the response follow that schema, may want the SDK to transform the schema. The Claude Go SDK offers this on the beta API. To get the transformation, hand the map schema to `BetaJSONSchemaOutputFormat()` and work with the beta API for that request.